`CONTRIBUTING.md` in Anthropic's GitHub repository anthropics/claude-for-legal is a brief set of notes addressed to anyone writing or editing a plugin in that repository. Titled "Contributing to Claude for Legal," the file limits itself on purpose: it states that it should stay short and cover "the design principles that matter most for the quality of the output, not a style guide." Its contents include signing the CLA, one central design principle with its consequences, and workflow notes.